Scheduled tasks in Claude in Chrome are recurring browser tasks that run automatically on a schedule you choose: daily, weekly, monthly, or annually. You set the task once and Claude handles it from there. To schedule a shortcut, which is a saved set of instructions for Claude, click the clock icon in the upper right corner of the extension panel. Claude in Chrome is a Google Chrome extension available on paid Claude plans.